**Q: Our Claude apps gateway sits behind Microsoft Entra ID, and we'd rather track users by `oid` than by `sub`. Is `sub` hardwired?**

Not since Claude Code 2.1.312, released October 27, 2026. That version added the `oidc.user_id_claim` option to the Claude apps gateway. It lets the gateway identify each person by a claim in the OIDC id_token (the sign-in token from your identity provider) other than `sub`. Microsoft Entra ID's `oid` was the example given with the change, so your case is exactly what it covers: point `oidc.user_id_claim` at `oid`, and the gateway recognizes people by that claim. The option isn't limited to Entra ID, since it was described as accepting an id_token claim other than `sub` in general.